A product manager at a publishing house plans to retire an add-on and first wants to know how it has been shared. Asking around by email has produced only partial answers, so she turns to a developer who maintains the company's Go tooling for its Anthropic organization.

The developer uses `client.Organization.Plugins.Shares.List` from the Anthropic Go SDK, which lists the shares of one plugin. It needs the plugin's ID as a string and a query value of type `anthropic.OrganizationPluginShareListParams`.

```go
shares, err := client.Organization.Plugins.Shares.List(
	ctx,
	pluginID,
	anthropic.OrganizationPluginShareListParams{},
)
```

This sends GET /v1/organizations/plugins/{plugin_id}/shares. The return type is `*pagination.PageCursor[anthropic.PluginShare]`, a page in which each entry is an `anthropic.PluginShare`.